A product manager at a bicycle maker attaches a design document to a project in Claude, and the attachment is refused. He asks his IT colleague two things: whether a copy was kept anyway, and who decided that this file should be turned away.

His company uses Claude Enterprise with inference hook file checks, in beta as of December 9, 2026. Inference hooks connect Claude to an organization's existing data security tools, and file checks let those tools allow or deny an attached file by its Microsoft Purview sensitivity label or its content. On the first question, Anthropic says that denied files aren't stored or passed to Claude. On the second, the organization sets the rules in its own tools. If he thinks the refusal was a mistake, the rule to look at sits in his company's data security tools.